# How the two directions of a Claude connector file transfer work

A tool on a remote MCP server can take a file from Claude (an upload) or hand one back (a download). Both rely on File Uploads and Downloads, an experimental MCP extension identified as `io.modelcontextprotocol/files`, and both use *targets*: objects in a result's `_meta` that carry a URL.

**What a call declares.** With the Python SDK `mcp` 2.3.0, the declaration sits at `ctx.meta["io.modelcontextprotocol/clientCapabilities"]["extensions"]["io.modelcontextprotocol/files"]`. A server reads it only if `ctx.protocol_version >= "2026-07-28"`. Older revisions, and settings with an unknown `"revision"` key, are handled as if neither direction were declared.

**Uploads take two calls.** The first has `params.request_state` set to `None`. The server answers with `resultType` `"input_required"`, a `requestState`, and an `uploads` list in `_meta` under the extension's name. Each entry gives `fileId`, `url`, `headers` with the file's `mimeType` as `Content-Type`, and `credentials` set to `"omit"`. The call that brings `request_state` back goes to your own handler, `second_call`. Two refusals can come earlier:

* If upload support isn't declared, and the file has a `size` above 0 and no `data`, the server raises `MCPError` from `mcp.shared.exceptions` with code `-32021`. Its message says that the app can't send files to this connector, and its data is `{"requiredCapabilities": {"extensions": {"io.modelcontextprotocol/files": {"upload": {}}}}}`.
* If the first call's file includes `data`, the server returns a `complete` result with `isError: True`.

**Downloads start from the tool's result.** That result states where the file is, and Anthropic's servers fetch it from there. Each file gets one target in the `downloads` array under the extension's name in `_meta`. The tool also describes the file in `content`, and in `structuredContent` when the result has that field.